**Q: Is Runlayer pitched only at security teams? It sounds like a lockdown tool to me.**

Not only. Runlayer, the Claude-powered AI security and enablement platform in the Claude Marketplace, describes a problem with two sides. On one side, it says employees are running agents and connecting MCPs faster than the security team can see them. On the other, it says AI leaders have to drive adoption and prove return on investment (ROI) without a playbook. Runlayer's stated answer covers both groups: it says it gives every employee the "golden path" to build agents and delegate real work, with security and control built in. So by Runlayer's own account, enabling employees to use agents is as much the goal as controlling them.